# Troubleshooting HTTP problems after upgrading to Anthropic Python SDK v1

All three entries trace back to one change: version 1 of the Anthropic Python SDK makes its requests through `httpx2` and no longer through `httpx`.

## `TypeError` when creating the client

**Cause:** The `http_client=` argument received an `httpx.Client` or `httpx.AsyncClient` from the old `httpx` package. The SDK rejects it at construction time, so this error cannot go unnoticed.

**Fix:** Build the client from `httpx2`, or alias the package as shown in the last entry.

## Traces are empty, or mocks no longer intercept SDK calls

**Cause:** Tracing and APM (application performance monitoring) instrumentation and HTTP mocking libraries hook the `httpx` package. They keep working after the upgrade but silently stop seeing the SDK's requests. This happens even in a project that only passes plain values such as `timeout=30.0` or `max_retries=3`, which otherwise likely needs no change.

**Fix:** Point the tooling at `httpx2`. Running `httpx2.alias_httpx()` before anything else imports `httpx` does this, because it makes `import httpx` and `import httpcore` resolve to `httpx2` and `httpcore2` for the entire process.

## `RuntimeError` from `httpx2.alias_httpx()`

**Cause:** Something imported `httpx` before the call ran.

**Fix:** Move the call to the top of the application's entry point, ahead of every other import:

```python
# the very first lines of your entry point
import httpx2

httpx2.alias_httpx()

import httpx  # this is now the httpx2 module

assert httpx.Client is httpx2.Client
```

The assertion passes once the alias is active. Use this call in applications only. A library should never make it on behalf of its users.